A site reliability engineer named Ingrid is building a status screen in Rust. It should display the caps that apply to her company's whole Anthropic account, and she hoped to put an edit button beside each one.

The display part uses the organization rate limits resource in the beta namespace of the Anthropic Rust SDK:

```rust
// params: RateLimitListParams
client.beta().organization().rate_limits().list(params)
```

This call sends `GET /v1/organizations/rate_limits`, and awaiting it yields `Page<BetaOrganizationRateLimit>`.

The edit button has nothing to call here, because `list` is the only method on `client.beta().organization().rate_limits()`. An `update` method for rate limits exists only one level down, for a workspace, under `client.beta().organization().workspaces().rate_limits()`. Ingrid can show the organization's limits as read-only and offer editing on her per-workspace screens.